Trimming history is unnecessary when a Claude conversation continues under another account or on another cloud platform, such as Microsoft Foundry; send all of it, as you would after changing models. Expect a possible 403 error if Claude Code or the Claude Agent SDK is given a conversation that came from a different organization. Thinking blocks, which hold earlier reasoning, may also be dropped by the API when their account isn't in good standing. These rules belong to preserved thinking.